**Adaptive reasoning in Claude Code requests**

Adaptive reasoning is requested by Claude Code through a body field alone, with no beta header attached:

```
thinking: {"type": "adaptive"}
```

Claude Code includes this field for Claude Opus 4.6, Claude Sonnet 4.6, Claude Haiku 5.5, Claude Fable 5 and later models. It also includes it for any model name it does not recognize, such as an alias defined by an LLM gateway, because it treats unrecognized names as current models.